**Q: I added our plugin repo to `strictKnownMarketplaces`, so it should show up in Claude Code on everyone's machine now. Why doesn't it?**

The `strictKnownMarketplaces` allowlist only permits sources; it doesn't register any marketplace. Registration comes from an `extraKnownMarketplaces` entry in managed settings. That entry must itself pass the allowlist, because Claude Code refuses to register a managed marketplace whose source the allowlist doesn't match. Set both keys with matching sources:

```json
{
  "strictKnownMarketplaces": [
    { "source": "github", "repo": "your-org/your-marketplace" },
    { "source": "skills-dir" }
  ],
  "extraKnownMarketplaces": {
    "your-marketplace": {
      "source": { "source": "github", "repo": "your-org/your-marketplace" }
    }
  }
}
```

Check optional fields as well: an allowlist entry without `ref` doesn't cover a source with `ref: "main"`.